**Replacing a hand-kept table of model limits**

A browser-based prompt playground shows users how much text each Claude model accepts and what it can do. The developer keeps these values in a JSON file that he edits by hand, and he worries about typing errors and forgotten updates.

The Models API on Claude Platform covers this need: it lets code query a model's limits and capabilities programmatically. Claude Sonnet 5, whose ID on the Claude API is `claude-sonnet-5`, can be queried this way. The playground can ask the Models API about the model and fill its display from the answer, which removes the manual copying step.

For a sanity check while he makes the change, the published specifications of Claude Sonnet 5 are a 1M-token context window, 128K maximum output tokens on the synchronous Messages API, adaptive thinking, and text and image input with text output.